**Q: Which files do I carry over from my original Docker Compose machine to a second one serving the same MCP tunnel? And do permissions matter?**

For a Claude Enterprise MCP tunnel, copy four items from the first host (the machine you set up first) to the added host:

- `docker-compose.yaml`
- `config/`
- `data/tls.crt`
- `data/tls.key`

Permissions do matter for the two TLS files. Once they are on the added host, set the owner of both `data/tls.crt` and `data/tls.key` to `65532` and their mode to `0600`. If moving the files left a copy behind, such as a temporary one used for the transfer, delete it. The connect token isn't on this list, because the added host gets one named for it.